**An overnight translation batch with errored results**

A publisher translates whole novels overnight using batch requests on the Claude API. Each request sets `max_tokens` to 200,000 and sends the `output-300k-2026-03-24` beta header. After moving to Claude Sonnet 5.6, the batch was created without complaint, but those requests came back as `errored`.

Extended batch output isn't available on Claude Sonnet 5.6. The `output-300k-2026-03-24` header doesn't raise that model's output limit, so batch requests must keep `max_tokens` at 128,000 or less. The failure is easy to miss because the API still creates the batch. Each request over the limit then gets an `errored` result.

The publisher lowers `max_tokens` to at most 128,000 and splits longer output across requests, for example a few chapters each. This change concerns code coming from Claude Sonnet 5.5, Claude Sonnet 5, Claude Sonnet 4.6 or Claude Haiku 5.5.